A background-removal tool in a product-photo editor usually takes a while, so the code immediately tells Claude "started". Sometimes the job finishes at once, and the code appends the finished answer before Claude has replied.

The Claude Messages API answers with the 400 error `each tool_use must have a single result`, because two results for one call have no response from Claude between them. Here the older result is the async call's first running result, the `tool_result` with `status: "running"` that first answered the call. The fix depends on the newer one:

* When the newer result is final, as with the quick job, replace the two results with the newer one alone.
* When the newer result is also running, remove it, keep the first running result, and send the removed output after Claude's next response.